**New to this: the heartbeat response for my self-hosted environment work item has a `state` field. Which values should my code expect?**

There are five. In the response from the Claude API's beta Record Heartbeat endpoint (`POST /v1/environments/{environment_id}/work/{work_id}/heartbeat`), `state` reports the work item's current state as one of these strings:

- `"queued"`
- `"starting"`
- `"active"`
- `"stopping"`
- `"stopped"`

The last two have a side effect on the request: while a work item is `stopping` or `stopped`, the server doesn't compare the optional `expected_last_heartbeat` parameter against the stored heartbeat. The pre-built environment worker in the SDKs and CLI calls this endpoint automatically.